**Creating pages, sections and elements in WeWeb through Claude**

Assembling a page in WeWeb's no-code editor through Claude has matching entries in a Claude marketplace listing. For making a page, the listed tool is `createPage`. Adding a section corresponds to `addSection`, and adding elements corresponds to `addElements`. All three tools belong to the WeWeb plugin, whose listing at claude.com/marketplace/plugins/weweb says WeWeb MCP brings all of the editor's features to Claude users.